**The POSIX filesystem requirement for self-hosted agent memory**

A POSIX filesystem is one of the requirements for memory stores in Claude Managed Agents self-hosted sandboxes, a beta feature. The worker, which downloads each store into the sandbox and syncs changes back, needs `O_NOFOLLOW` whenever it opens a memory file. That dependency is the reason Windows hosts are not supported.